Midway through refactoring a billing script in the Code tab, Jamal sees Claude stop. A card reads **Auto mode switched to its built-in safety check for this session**, and nothing moves. He wonders whether he should restart the app.

No restart is called for, and he can keep working. Jamal's company runs Claude Desktop on third-party (3P) through an LLM gateway. In Auto mode, a safety check reviews Claude's actions and blocks the ones it judges risky. Sessions normally ask the model provider behind the gateway for that review, and this session has moved to the built-in check.

The pause comes from the card itself: where Code shows these words on a card, the turn waits until the user selects **Continue**. Jamal selects it, then tells the person who manages Claude Desktop or the gateway about the message.